Kenji, a DevOps contractor for an online bookshop, knows which memory store the client wants removed from its Amazon Bedrock setup, but he isn't sure which server address the request should go to or where the AWS region fits in.

Anthropic's example for the Claude API's beta Delete a Memory Store endpoint on Amazon Bedrock uses a regional host, `https://bedrock.$AWS_REGION.amazonaws.com`. The region is part of the hostname, and the store's ID closes the path:

```
https://bedrock.$AWS_REGION.amazonaws.com/anthropic/v1/memory_stores/$MEMORY_STORE_ID
```

Kenji sets the `AWS_REGION` environment variable to his region and `MEMORY_STORE_ID` to the store's `memstore_...` ID, then sends the request to that URL with the DELETE method. He has the client confirm the ID in writing first, as the deletion is irreversible.